**Q: My MCP App shows "Claude got your request!" whenever `app.sendMessage` resolves without an error. That's safe, since a clean result means the user approved it, right?**

It doesn't mean that. Claude acts on an MCP App's message only with the user's agreement, and a result with no error can reach your app before the user agrees. The result also doesn't reveal what the user decided, so your script can't learn from it whether they allowed the message or declined. Don't treat it as evidence that Claude read the message. Replace your status text with wording that claims less. "Continue in the conversation." works because it points the user back to Claude without saying that the request was read or approved.